An app that embeds Zoom meetings may need to know whether AI Companion is enabled and which of its features, such as smart summary or smart recording, are available. The partner-built Zoom plugin for Claude, published in Anthropic's knowledge-work-plugins repository, describes a Zoom Meeting SDK controller for this job: `InMeetingAICompanionController`. According to the plugin's AI Companion reference, the controller manages AI Companion features within meetings by reporting status and available features. On Android it comes from the in-meeting service:

```java
InMeetingAICompanionController aiController = inMeetingService.getInMeetingAICompanionController();
```